**`"mcp_oauth"` on create and on update (Claude Managed Agents, Ruby SDK)**

`"mcp_oauth"` is the value of `type` in the `auth` hash when a Claude Managed Agents vault (beta) stores an OAuth credential for an MCP server. It is not limited to creation. In Ruby it opens the `auth` hash given to `client.beta.vaults.credentials.create`, and it is included again in the shorter `auth` hash given to `client.beta.vaults.credentials.update`, as shown here.

```ruby
client.beta.vaults.credentials.update(
  credential.id,
  vault_id: vault.id,
  auth: {
    type: "mcp_oauth",
    access_token: "xoxp-new-...",
    expires_at: "2026-05-15T00:00:00Z",
    refresh: {refresh_token: "xoxe-1-new-..."}
  }
)
```